A command-line code review helper should print Claude's reasoning summary as well as its verdict, both live in the terminal. The developer needs to tell the two kinds of text apart as they come in.

With the Anthropic Python SDK, iterating over the stream object inside `client.messages.stream()` yields the individual events. Incremental content arrives in `content_block_delta` events, and `event.delta.type` identifies the kind. A `"thinking_delta"` holds reasoning text in `delta.thinking`, while a `"text_delta"` holds answer text in `delta.text`. Setting `display` to `"summarized"` requests the reasoning summary, which many Claude models omit by default.

```python
client = anthropic.Anthropic()

with client.messages.stream(
    model="claude-opus-5-6",
    max_tokens=20000,
    thinking={"type": "adaptive", "display": "summarized"},
    messages=[{"role": "user", "content": "Review this function: def add(a, b): return a - b"}],
) as stream:
    for event in stream:
        if event.type == "content_block_delta":
            delta = event.delta
            match delta.type:
                case "thinking_delta":
                    print(delta.thinking, end="", flush=True)
                case "text_delta":
                    print(delta.text, end="", flush=True)
```